**How to offer a workflow as an MCP prompt**

Authors of Model Context Protocol (MCP) servers use prompts to ship parameterized templates for a domain or to show the best way to use the server. A prompt is reusable and structured: it defines the inputs it expects and the pattern of interaction. These steps follow protocol version 2026-07-28.

1. **Pick a task that users repeat.** Vacation planning suits a travel server. Without a template, each user describes the trip in unstructured natural language.

2. **Decide what the workflow draws on.** A prompt can be context-aware and reference available resources and tools, for example calendar data and a flight search tool, to form a comprehensive workflow.

3. **Write the definition.** Give it a `name`, `title`, `description` and `arguments` array. Each argument entry has a `name` and a `description`, with `required` as an optional field.

```json
{
  "name": "plan-vacation",
  "title": "Plan a vacation",
  "description": "Guide through vacation planning process",
  "arguments": [
    {
      "name": "origin",
      "description": "City to depart from",
      "required": true
    },
    {
      "name": "budget",
      "description": "Total budget in USD",
      "required": false
    }
  ]
}
```

4. **Return it from `prompts/list`.** Clients call this method to discover prompts. It answers with an array of prompt definitions, including the arguments that each one accepts.

5. **Handle `prompts/get`.** This method retrieves one prompt, and what it returns is an array of prompt messages.

With further arguments for destination, dates and travelers, the user selects "Plan a vacation" and supplies structured input such as New York to Barcelona, June 15-22, $3000, 2 travelers. The workflow then executes consistently, based on the template.